To start Claude Code's Remote Control server without being asked which spawn mode to use, pass the choice as an option: `claude remote-control --spawn=same-dir` or `claude remote-control --spawn=worktree`. Either value skips the question. Rerunning the command and picking a mode at the prompt also works. When the spawn mode question is asked and goes unanswered, the server doesn't start and Claude Code reports:

```text
Remote Control did not start: "Choose [1/2] (default: 1):" got no answer. You can run `claude remote-control` and choose, or pass --spawn=same-dir or --spawn=worktree.
```